**Is the `timezone` on a Claude Managed Agents schedule only used once, to work out a fixed UTC time when I create it?**

No. A scheduled deployment (part of the Managed Agents beta, it starts agent sessions on a cron schedule) matches the cron expression against the literal wall clock of the IANA timezone you name, such as `"America/Los_Angeles"`. With `"0 20 * * *"` and `America/New_York`, the trigger stays at 8:00 PM local time whether New York is on EST or EDT.

Literal matching has two side effects on the days the clocks change. A local time that doesn't exist on a spring-forward day, such as 2 AM, is not triggered at all. A local time that occurs twice on a fall-back day fires twice.